**Local session list and remote session list**

The local session list in the Claude Compliance API offers no organization filter and no user filter. The remote session list offers both: `organization_ids[]` narrows it by organization, and `user_ids[]` narrows it by `user_...` ID. For local sessions, the way to link a session to a person is the `user.id` value on each session object.